**`prefix_mismatch_behavior` with thinking off**

`thinking.block_binding.prefix_mismatch_behavior` is a beta Claude API setting, added by the header `thinking-binding-controls-2026-08-01`. It chooses between a 400 error and dropping blocks when a returned thinking block fails the prefix check, the test that the content before the block is unchanged. The setting can't be sent with thinking off. If thinking is `"disabled"` or `"between_tools"`, including it causes a 400 error on every model. This `thinking` value is a working combination on Claude Opus 5.6:

```json
{
  "type": "adaptive",
  "block_binding": {"prefix_mismatch_behavior": "drop_block"}
}
```